Tom, a graduate student maintaining lab software, keeps pasting a file and the output of his version control status into Claude Code by hand. He wants his saved prompt to pull in both on its own.

Claude Code slash command files have a syntax for each, listed in the plugin-dev command-development skill. Writing `@path/to/file` includes that file's contents. An exclamation mark followed by a command in backticks executes the bash command and includes its output. This example runs two Git commands:

```markdown
---
description: Show Git status
allowed-tools: Bash(git:*)
---

Current status: !`git status`
Recent commits: !`git log --oneline -5`
```

A file reference can also take an argument. A prompt line such as `Generate documentation for @$1` includes the file whose path is the first argument.